**Worked example: sizing a tool-equipped prompt on Google Cloud (Anthropic managed)**

A developer who runs Claude on Google Cloud in the Anthropic managed setup wants to know how large a prompt is once its system text and tool definition are included. Claude's beta `count_tokens` endpoint answers that without creating a Message.

On this platform the URL carries the identifiers: the Google Cloud project and the workspace ID both sit in the path, ahead of `/invoke/v1/messages/count_tokens`. Authentication is a bearer token that `gcloud auth application-default print-access-token` prints when the command runs.

```bash
curl https://claude.googleapis.com/v1/projects/$ANTHROPIC_GOOGLE_CLOUD_PROJECT/locations/global/workspaces/$ANTHROPIC_GOOGLE_CLOUD_WORKSPACE_ID/invoke/v1/messages/count_tokens \
    -H 'Content-Type: application/json' \
    -H 'anthropic-version: 2026-10-21' \
    -H "Authorization: Bearer $(gcloud auth application-default print-access-token)" \
    -d '{
          "messages": [{"content": "Hello, world", "role": "user"}],
          "model": "claude-opus-5-5",
          "system": [{"text": "Today'\''s date is 2024-06-01.", "type": "text"}],
          "thinking": {"type": "adaptive"},
          "tools": [{
            "input_schema": {
              "type": "object",
              "properties": {"location": {"type": "string"}},
              "required": ["location"]
            },
            "name": "name"
          }]
        }'
```

The body holds `messages`, `model`, a `system` array of text blocks, adaptive `thinking`, and `tools` entries made of a `name` and an `input_schema`. That layout is identical on Amazon Bedrock, Claude Platform on AWS and Microsoft Foundry.

An HTTP 200 reply is a JSON object of the form `{"context_management": {"original_input_tokens": 0}, "input_tokens": 2095}`, where the figures are samples rather than the count for this request. The developer's answer is `input_tokens`, the total over messages, system prompt and tools. When `context_management` is not `null`, its `original_input_tokens` field gives the count from before context management was applied.